**Bad Versus Good: Three Comparisons from the grant-rfp-writer Gotchas File**

The GitHub repository anthropics/knowledge-work-plugins holds Anthropic's small-business plugin, and one of its skills is grant-rfp-writer. The skill's gotchas reference file describes failures in grant and RFP (request for proposals) writing that waste an evening, lose a winnable bid or create legal risk, and it teaches each through a bad and a good example. Three of those illustrative pairs follow.

| Situation | Bad | Good |
|---|---|---|
| Eligibility | Start the technical approach for the Fort Whitfield HVAC solicitation, although Section L requires three federal contracts over USD 500k. | Issue a NO-BID stating the requirement, the organization's one contract (USD 310k, 2024), and that two more qualifying contracts would make the 2029 recompete a real target. |
| Signatures | Find out on submission day that SF-33 needs a wet signature and the director is out of town. | Count signature routing backwards from the deadline like any other task. |
| Page allocation | Spend eight polished pages on a 10-point management plan and two thin pages on 30-point past performance. | Put the pages where the points are. |

In the eligibility pair, Claude is told to check for hard disqualifiers, meaning mandatory requirements the organization does not meet, before it drafts anything. A recompete is a later round of competition for the same contract, so the NO-BID doubles as a note on what to build toward.

In the allocation pair, the file's reasoning is that the evaluation section of a solicitation is a published scoring rubric. Writing the interesting section instead of the valuable one loses the bid by a margin that shifting the effort would have closed.